**Q: We have a sizable Python codebase written against the pre-1.0 Anthropic SDK, with `httpx` objects all over it. Is there any official help for moving it forward?**

Two resources cover this. The first is the v1 migration guide in the `anthropic-sdk-python` repository on GitHub: https://github.com/anthropics/anthropic-sdk-python/blob/main/MIGRATION.md. The second is the command `/claude-api upgrade python`.

The migration is needed because the Anthropic Python SDK for the Claude API has been built on `httpx2` instead of `httpx` since version 1.0. Objects from the `httpx` package, such as timeouts, clients, transports and limits, are rejected or fail at request time on those versions. Wherever your code imports the HTTP library itself, the import becomes `import httpx2 as httpx`.